**Q: My downstream code expects one finished message object, and I need more than 21,333 output tokens. Do I have to stitch stream events together by hand?**

You don't. The Anthropic TypeScript SDK has a streaming helper that gives you the complete message. Replace the non-streaming `client.messages.create()` call with `client.messages.stream()`, then call `finalMessage()` on the stream:

```typescript
const stream = client.messages.stream({
  max_tokens: 25000,
  messages: [{ role: "user", content: "Hello, Claude" }],
  model: "claude-opus-5-6"
});
const message = await stream.finalMessage();
```

Streaming is the recommended fix for the `AnthropicError` that the SDK throws when a non-streaming Messages request has `max_tokens` above 21,333 and no `timeout` is set. If you later want to read the events yourself, pass `stream: true` instead.